"Structured outputs schema rules", a Claude API guide, has two parts that describe only models later than Claude 5.5: the order of properties given in "Property ordering", and "Schema compilation". Neither describes Claude Mythos Preview or models with a version number of 5.5 or lower, with one exception. The 429 error covered there applies to all models.